`zoomSdk.openUrl()` is the method that a Zoom App should use in place of `window.open`, because Zoom's embedded browser supports `window.open` only in a limited way. The `zoomSdk` object is imported from `@zoom/appssdk`, the SDK that links the app's frontend to the Zoom client. The partner-built Zoom plugin in Anthropic's knowledge-work-plugins repository lists this among the embedded browser's limitations, along with two others: browser extensions are not supported, and there is no access to browser-level storage across different apps.